`request_body_id` is a UUID on Claude Code's `claude_code.api_request_body` OpenTelemetry event that identifies one attempt's request body. The `api_response_body` event for the attempt that succeeds carries the same value, so a response can be paired with the exact request that produced it. The attribute requires Claude Code v2.1.274 or later, and both events are logged only when `OTEL_LOG_RAW_API_BODIES` is set.